**@localden and @pcarleton in the MCP community**

The GitHub accounts @pcarleton and @localden belong to Paul Carleton and Den Delimarsky respectively, who share Anthropic as their organization. Within the Model Context Protocol (MCP) community, each holds the role of facilitator with an initial term. The group that they facilitate is the MCP Security Interest Group, the first stop for MCP-specific security topics.